**Prerequisites compared: three Claude Platform capabilities that depend on someone else's step**

Some platform capabilities can't be switched on by application code alone. Three changes from November 2026 each depended on a prior action or condition.

*Self-hosted Claude Managed Agents* (launched November 12, 2026) started with a request for access to the organization's Anthropic account team. The organization then operated the full Managed Agents service on infrastructure of its own, a wider scope than self-hosted sandboxes. Agents, sessions and session history were stored on that infrastructure. The organization also picked the provider that receives the server's model requests, and Anthropic was the default.

*Linked billing* (launched in beta on November 17, 2026) depended on the customer. It let the users of a developer's app pay for the app's Claude usage through their own Claude organization. It worked for customers whose organization pays Anthropic directly for API usage, and the customer had to link the organization first. The developer's part was the `user-profiles-billing-2026-10-01` beta header and a `billing_policy` value on each `/v1/messages` or `/v1/chat/completions` request, which selected the payer. The customer kept two controls in the Claude Console: a spend cap for the app and the option to unlink it.

*Account activities in the Compliance API Activity Feed* depended on domain verification after November 13, 2026. Events such as sign-outs and account deletions were recorded only for members whose email domain the parent organization had verified. Extending coverage to members on other domains meant verifying those domains, a step that can affect SSO.